Festival season is over, and Amara, who maintains the tools for an events company, wants to shelve the assistant her team used for it. Before she does, she would like to see its different revisions.

The beta Bedrock API in the Claude Platform docs has an endpoint for each step, and both extend the path of a single agent:

```
GET  /anthropic/v1/agents/{agent_id}/versions
POST /anthropic/v1/agents/{agent_id}/archive
```

She first calls List Agent Versions, a `GET` request on the `/versions` path, with the agent's ID in place of `{agent_id}`. Then she calls Archive Agent, a `POST` request on the `/archive` path. Archiving has its own path, separate from Update Agent, which is a `POST` to `/anthropic/v1/agents/{agent_id}` with no suffix.